`/v1/organizations/telemetry_destinations` is the collection path for telemetry destinations in the Claude API's beta Organization reference. A `POST` registers an OpenTelemetry destination for the organization. A `GET` lists the organization's destinations, newest first, and it can optionally be limited to the destinations that cover given workspaces.

```
POST /v1/organizations/telemetry_destinations
GET  /v1/organizations/telemetry_destinations
```